**Handing a follow-up turn to Haiku 5.5 or Sonnet 5.5**

Reasoning from Claude Opus 5, Opus 5.5, Opus 5.6, Sonnet 5.6, or a Fable or Mythos model isn't available on a turn answered by Claude Sonnet 5.5 or Claude Haiku 5.5; the API drops those thinking blocks for the request. Sonnet 5.5's blocks are lost on Haiku 5.5 too, although Sonnet 5.5 reads Haiku 5.5's. Each of the two reads its own blocks, plus those from Opus 4.8, Sonnet 5, Haiku 4.5, and older Opus, Sonnet, and Haiku models.